During a handover, the new infrastructure owner at a media company asks which encryption key each Anthropic Workspace uses. Nobody on the old team wrote it down.

Terraform can read the answer. The `anthropic_beta_workspaces` data source in the Anthropic Terraform provider, now in public beta, exposes `external_key_id` for each Workspace. It is the ID of the customer-managed encryption key (CMEK) configuration that the Workspace uses, and when it is set, data stored for that Workspace is encrypted with the referenced key.

```hcl
data "anthropic_beta_workspaces" "listing" {}

output "keys" {
  value = { for w in data.anthropic_beta_workspaces.listing.items : w.id => w.external_key_id }
}
```

In this data source the attribute is read-only. Setting the field on a Workspace requires CMEK to be enabled for the organization, and the key configurations that it points to are created with the External Keys API.